A review case in Anthropic's beta Compliance API can't be reopened once it is closed, and responding to a case closes it. An organization's conclusion should therefore be settled before it is submitted. The submission is made with `POST /v1/compliance/review/cases/{case_id}/respond`, where `{case_id}` identifies the case, and the Claude Platform names this endpoint Respond to Review Case.